The published key fingerprints table is where Anthropic announces a planned new signing key for the Access Transparency log (beta). The announcement comes at least 30 days before the key signs its first checkpoint, the signed statement that commits to the log's entries. In a planned rotation, the `log_keys` array returned by the Compliance API's `GET /v1/compliance/transparency_log/keys` also lists the key during that time.